**Unmatched `/<name>` prompts in the Claude Agent SDK**

An unmatched `/<name>` is a slash prompt that corresponds to no command in the session and to no built-in Claude Code command. In the Claude Agent SDK it doesn't fail the query. Claude Code passes the prompt to Claude as an ordinary message and adds a note that the command didn't run, so one model turn is spent and Claude's reply is returned. Before Claude Code v2.1.274, the result was `Unknown command: /<name>`, and no model turn was used.